Two tests for a football analytics app send Claude the same finished match-footage breakdown. One uploads the whole conversation and passes. The other sends only the newest message and gets a 404. The developer suspects the result is malformed.

The difference lies in the request type. On Claude Messages API message threads (beta, header `message-threads-2026-08-12` on every request), a create request, `"thread": {"type": "create"}`, carries the full conversation and accepts every async tool result that a request without `thread` accepts. A continue request, `"thread": {"type": "continue", "previous_message_id": ...}`, carries only new messages, and when it sends a result it can return a 404 with code `thread_not_found`.

This makes the create request the way out of that error: replay the conversation from your own copy with the footage breakdown included. The new thread can also expire or return the error for a later result, so the handler stays in place.